"An unlimited workforce for any job" is how one Claude Marketplace listing describes AI agents that a team assigns and reviews the way it would any teammate. Per that listing, the agents can be ready-made or custom, and they begin working as soon as they join. The product making this offer is monday, an AI workspace powered by Claude.